A tool that returns a masked address cannot leak the full one, and a log tool could carry the filter rule that WARN lines are informational while ERR lines matter. Those two ideas are offered as options in the single-agent-loop-kit support-desk example, where both rules were written in prompts. The first would handle the account prompt's output rule, "never print a full street address" (`account.md:4`, repeated in `router.md:20`). The second concerns `diagnostics.md:3-4`. They appear in the prompt notes of the "Single loop plan" from the 2026-10-08 audit.